Custom widgets in Claude for iOS (beta on Pro, Max, and Ultra plans) respond to the device's text size. Above the default size, widget text gets larger wherever it has room. At accessibility text sizes, a large widget shows less content in larger text. When a widget's colors are hard to tell apart, the user can ask Claude to add words or symbols.